A ceiling reported as `not signed` or as changed since signing, or the failure `policy/ or agentpolicy.yaml changed since 'make keys' copied it`, has one cause in the claude-quickstarts `openshell-policy/` demo: files were edited after the demo's copy under `state/demo/` was made and signed with a local key. The ceiling is the signed limit inside which `make check` proves the `hello` profile, using OpenShell's `openshell-prover` from PATH. Re-signing in production is the policy owner's job. In the demo, the target that copies and signs again is `make keys`.